**`--enable-auto-mode` (removed Claude Code CLI flag)**

`--enable-auto-mode` was removed from Claude Code in v2.1.111. Auto mode is now in the `Shift+Tab` cycle by default, the cycle that switches between permission modes, so no flag is needed to put it there. To start a session in auto mode, use `--permission-mode auto`:

```bash
claude --permission-mode auto
```